A human-agent team roster drafted with the prompt from Claude Academy's course "Building Effective Human-Agent Teams" records four details for each job. It states who leads, which is either a named person or the shared AI agent; who drafts or prepares; how often the job runs; and how the work gets checked. The relevant prompt lines are:

```text
For each job, say who leads (a named person or the agent) and who drafts or prepares. Add how often it runs and how the work gets checked.
```